The tres-recon-gaps skill of the TRES Finance plugin for Claude Code groups reconciliation gap rows by `asset.symbol` by default and shows the net fiat gap in each group header. On request it groups by wallet, using `belongsTo.identifier`, with the same sorting. Groups are ordered by absolute net fiat gap descending and rows within them by absolute fiat gap descending. Ordering never uses the token gap, so a very large token gap with tiny fiat value still appears, near the bottom.